**A conversation about an overnight documentation job**

*Junior:* Our nightly job has Claude Opus 5 write reference docs for each code module on the Claude API. A few modules could need 180K tokens of output. Is that allowed?

*Senior:* That depends on which API carries the request. The 128K-token max output for Claude Opus 5 is the limit of the synchronous Messages API. On the Message Batches API the model supports up to 300K output tokens, provided you send the `output-300k-2026-03-24` beta header.

*Junior:* Does batching cost extra?

*Senior:* It costs half. Batch API requests get a 50% discount on both input and output. Claude Opus 5's base rates are $5 and $25 per million tokens, so in a batch you pay $2.50 and $12.50. Your 180K-token output would come to $2.25, where the base rate implies $4.50.

*Junior:* Separately, every request starts with the same style guide. I thought of using prompt caching for it.

*Senior:* How long is the prompt you would cache?

*Junior:* About 400 tokens.

*Senior:* Then it is too short. The minimum cacheable prompt length on Claude Opus 5 is 512 tokens.

*Junior:* I was going to paste the model's limits into a constants file so the job can check itself.

*Senior:* Let the code ask instead. The Models API returns a Claude model's limits and capabilities programmatically, and that includes Claude Opus 5.